SEP-1319, a Model Context Protocol (MCP) proposal created on 2025-08-08, counts tools that parse the MCP specification to generate code or documentation among the parties it primarily affects. Such tools take the specification's structure as input, and that structure is what the proposal changes. Parameters once nested inside a method definition become top-level schemas, as in this TypeScript definition for the `tools/call` request:

```ts
export interface CallToolRequestParams extends RequestParams {
  name: string;
  arguments?: { [key: string]: unknown };
}
```

The JSON messages on the wire stay the same under SEP-1319.